**Console map: the controls for risk detection**

In self-hosted Claude Managed Agents, risk detection runs checks that review the sessions of chosen agents. Most of its controls sit on the **Risk detection** page of the console on your server, many of them behind the **More actions** (⋯) menu. One important control, **Resume**, lives elsewhere.

| Goal | Location | Action |
|---|---|---|
| Pick the reviewed agents during setup | **Risk detection** page | Click **Turn on risk detection**, then uncheck the agents to leave out |
| Change the reviewed agents later | **More actions** | **Select agents** |
| Read a finding | Results rows on the **Risk detection** page | Select a risk, then a session |
| Pause agents automatically | **More actions** | Turn on **Auto-pause** and confirm |
| Bring back a paused agent | The agent's own page | An administrator clicks **Resume** |
| Stop the checks | **More actions** | **Turn off risk detection** |

The results list has one row for every combination of risk and agent, sorted so that high risk comes first. Opening a session from a row reveals the finding, the evidence behind it, and a recommended fix.

**Auto-pause** is a setting of its own, apart from turning on risk detection. A pause stops the agent's running sessions, blocks new ones, and permanently ends the sandboxes of all its sessions. **Resume** doesn't recreate those sandboxes, and the next check can pause the same agent again.

One operation isn't in the console at all. **Turn off risk detection** only stops the checks. Switching the feature off on the server requires setting `serve: false` under `risk_detection` in the settings file and applying the change. Before doing that, resume every paused agent that should run again, because the console can't resume them afterward.